When every instance of a Model Context Protocol (MCP) server relies on one store to pair client replies with running tool calls, that store can be a single point of failure unless it has backup, replication and high availability. Horizontal scaling is held back by the same store, and serving multiple regions forces a choice between sticky routing and costly global replication. These objections to the shared persistent storage layer were raised in SEP-2322, a Final proposal created 2026-02-03 and titled Multi Round-Trip Requests.